Two partners in an interior design studio disagree about where reports should land. One keeps everything in Notion, the other designs in Canva, and neither wants to be asked the same follow-up every week.

The smb-onboard skill in Anthropic's Small Business plugin records the choice in the Output preference field of the `## Business context` profile. The value is one of "visual artifacts" (the default), "docx", "md", "notion", "canva" or "best for skill".

Two values bring an extra field. If the preference is "notion", Notion destination holds the parent page or database the owner named for skill output. It is asked once, the first time a skill needs it. If the preference is "canva", Canva brand kit holds the name and id of the chosen brand kit, or "none". It is also asked once, either by Step 4 of the brand-style skill or the first time a skill needs it.